# Review notes on a draft runbook for exporting Claude Enterprise data

A colleague drafted these instructions for a Claude Enterprise organization:

> 1. Any Owner opens Settings > Privacy and clicks the export button.
> 2. Sign out, then download the file from the emailed link.
> 3. The file will have conversations, user data and security center attestation data.
> 4. Use the same steps to get audit logs.

**Step 1 names the wrong role and the wrong page.** The organization data export is restricted to the Primary Owner on Team and Enterprise plans. That person, working in the Claude web app or Claude Desktop, clicks their initials in the lower left corner, selects "Organization settings," opens "Data and privacy," and clicks "Export Data." Settings > Privacy is where members run personal exports when the organization allows it.

**Step 2 will fail.** Downloading from the emailed link requires the Primary Owner to be signed in to their Claude account. Remove the instruction to sign out.

**Step 3 overstates the contents.** Conversation data and user data are included. Security center attestation data is excluded, so strike it from the list.

**Step 4 merges two processes.** An Enterprise Primary Owner exports audit logs by following a process of its own. Replace the step with a pointer to "How to access audit logs" at `https://support.claude.com/en/articles/9970975-how-to-access-audit-logs`.